**Q: So changing effort and tools after compaction caches better than changing nothing at all? $0.75 beats $0.81.**

Caching is not the reason. In Anthropic's August 2026 triage-agent test on Claude Sonnet 5, those two groups' cache re-write costs differed by under $0.01 USD.

Two other things explain the gap. The $0.75 USD sessions ran at low effort until they switched to the default effort and added a tool right after compaction, while the $0.81 USD no-change sessions used the default effort throughout. Also, two no-change sessions compacted a second time near the end. For timing, sessions first compacted (summarized their context) at request 21 to 25, once the prompt passed an 80,000-token trigger, and 16 of the 21 sessions did so at request 22.